**Component View and Client View in the Zoom Meeting SDK for Web: a comparison**

The Zoom Meeting SDK for Web offers two ways to put a Zoom meeting into a web page, Component View and Client View. The partner-built Zoom plugin for Claude, in the anthropics/knowledge-work-plugins repository, sets them side by side in its `zoom-meeting-sdk-web-component-view` skill.

| Aspect | Component View | Client View |
|---|---|---|
| API style | Promises | Callbacks |
| Event subscription | `on()`/`off()` | `inMeetingServiceListener()` |
| Password parameter | `password` | `passWord` |
| Container | Custom element | Automatic `#zmmtg-root` |
| UI | Embeddable | Full-page |
| Preloading | Not needed | `preLoadWasm()` |
| Language | Init option | `i18n.load()` |

The most visible difference is where the meeting appears. Component View draws an embeddable UI inside an element that the developer supplies, while Client View takes over the full page and uses its own automatic `#zmmtg-root` container.

Startup differs as well. Client View preloads with `preLoadWasm()` and loads its language through `i18n.load()`. Component View has no preloading step, and its language is one of the options passed to `client.init()`, as in `language: 'en-US'`.

The password parameter differs by a single letter. Component View spells it `password`, all lowercase, and Client View spells it `passWord`, with a capital W.

Asynchronous work also takes a different shape. Component View's API is Promise-based and suits async/await, with listeners added by `on()` and removed by `off()`. Client View relies on callbacks and listens through `inMeetingServiceListener()`.

On features, the skill says that Component View supports core meeting functionality but that some Client View features may not be available in it. Additional features can be requested by contacting Zoom Developer Support.